**In Python I read `result.embeddings` from the `voyageai` package. I moved to raw HTTP and there's no `embeddings` field in the JSON. What changed?**

The Atlas Embedding and Reranking API returns Voyage AI vectors inside an array named `data`. For two inputs sent to `voyage-4`, the response has this shape (vectors shortened):

```json
{
  "object": "list",
  "data": [
    {
      "object": "embedding",
      "embedding": [-0.013131560757756233, 0.019828535616397858 /* ... */],
      "index": 0
    },
    {
      "object": "embedding",
      "embedding": [-0.0069352793507277966, 0.020878976210951805 /* ... */],
      "index": 1
    }
  ],
  "model": "voyage-4",
  "usage": {
    "total_tokens": 10
  }
}
```

Every entry in `data` is marked `"object": "embedding"`, holds its floats under the singular key `embedding`, and has an `index` counted from 0. At the top level you also get `"object": "list"`, the `model` name, and the token usage in `usage.total_tokens`.